A developer meeting Zoom Realtime Media Streams (RTMS) for the first time is told to begin with the preflight checks in `RUNBOOK.md`. Learning the architecture comes second, and picking between the SDK and a manual implementation comes third. The remaining three steps are studying the lifecycle, configuring media types and, last, troubleshooting. This six-step order comes from zoom-rtms, the RTMS reference skill in the partner-built Zoom plugin, which is published in the GitHub repository anthropics/knowledge-work-plugins.